Moving a Go service from one Amazon Bedrock endpoint to the other changes the function it calls but not the package it imports, which remains `github.com/anthropics/anthropic-sdk-go/v2/bedrock` in the Anthropic Go SDK. Code written for the `InvokeModel` API on `bedrock-runtime` relies on either `bedrock.WithConfig(cfg)` or `bedrock.WithLoadDefaultConfig(ctx)`. After a switch to `bedrock-mantle`, streaming happens over SSE (server-sent events), and the function to use is `bedrock.NewMantleClient`.